**Test plan for a cutover to `claude-fable-5-2`**

This plan covers an agent leaving Claude Fable 5.1 for Claude Fable 5.2. Cases 1 to 4 match the four breaking changes between those models.

**1. Edited history.** Rewrite an earlier turn in a conversation that contains thinking blocks, then resend it. The history-editing check, which guards against such edits, is enforced for every account on Claude Fable 5.2 and Claude Mythos 5.2. A pass on Claude Fable 5.1 proves little, since edited history there might or might not get a 400.

**2. Rollback.** Confirm that no code path depends on an older model reading thinking blocks written by Claude Fable 5.2. No earlier-released model can read them, and that includes Claude Fable 5.1.

**3. Computer use.** Search for `computer_20251124`. Claude Fable 5.2 answers it with a 400 on every platform except Amazon Bedrock, so a Bedrock-only test run will miss the failure. The replacement is `computer_toolset_20260801`.

**4. Advisor tool.** The executor is the model doing the task, and the advisor is the model it consults. With Claude Fable 5.2 as executor, verify that the advisor is `claude-fable-5-2` or `claude-mythos-5-2`. Nothing else is accepted.

**5. Forced tool use (regression).** Check that no request sets `tool_choice` to `any` or `tool`. That has returned a 400 since Claude Fable 5.1, where it was one of three breaking changes from Claude Fable 5, and Claude Fable 5.2 keeps the rule.

**6. Structured outputs.** Run this case in the organization that will serve production. If that organization uses CMEK (customer-managed encryption keys), structured outputs are not available with Claude Fable 5.2.